Configure Memory, a plugin in the Claude marketplace, lets Claude write to and remove from a user's Configure profile, the memory that the user carries between AI assistants. Told to remember something, or a few things at once, Claude saves them to the profile. If the user later has a change of mind, Claude can delete a memory that it saved.